An internal communications writer has to explain to employees what the company's new AI program is for, and she wants to see how another chief executive put it in a few sentences.

Dave Peacock, CEO of the retail solutions provider Advantage Solutions, gave his answer in Anthropic's case study on the company's 2026 Claude Enterprise rollout. "The way I think about AI is simple: it's an enabler," he said. He then named three groups: "It enables our teammates to do more meaningful work, our leaders to make faster and better decisions, and increasingly, it's going to enable us to show up for our customers in ways that truly set Advantage apart." He stated the effects on teammates and leaders in the present tense and the effect on customers as something still growing. Peacock was himself among the leaders trained on Claude.